**Q: I expected `config.self_hosted` on the `anthropic_beta_environment` data source to have its own set of settings, the way the cloud side does. It has fields too, doesn't it?**

Not in the documented schema. In the Anthropic Terraform provider, the read-only `config` attribute of `anthropic_beta_environment` holds the environment configuration, which is either Anthropic Cloud or self-hosted. The two environment types appear as `config.cloud` and `config.self_hosted`. The nested schema for `config.self_hosted` lists no attributes at all. The detailed settings are documented on the cloud side, where `config.cloud` contains `networking` and `packages`. So for a self-hosted environment there are no nested fields under `config.self_hosted` to read.